**`thread` disappears from an agent's requests midway**

An agent's first requests include `thread`, then one fails, and all remaining requests lack the field while the loop keeps working. The failure was `thread_unsupported_request`, the Claude API declining to use a message thread (the beta feature that stores a conversation server-side). No application code caught it. The failed turn went out again unthreaded, and threading stayed off for later turns, because the beta tool runner in Anthropic's SDKs runs its default thread with `continue_unthreaded`.